**A conversation about a build-maintenance agent on the Claude API (Python)**

Priya showed Tom her agent, which uses Claude to inspect failed builds. It had a custom tool for running shell commands and this line for reading Claude's verdict:

```python
action = re.search(r"I recommend (retry|rollback|escalate)", text).group(1)
```

"Start with that line," Tom said. "If you parse free-form text to work out what Claude intends, the structure belongs in a tool schema. A regex that extracts a decision tells you that the decision should be a tool call."

Priya pointed out that her prompt already asked for that exact wording.

"What your code wants is a JSON object with known fields, say an action and a build ID," he answered. "Prose that happens to mention them is a different thing. Define a tool with those inputs, and the schema enforces the shape. Claude returns a `tool_use` block holding the tool name and the arguments."

She asked whether the same tool could trigger the rollback through the team's deployment API.

"Yes. Tool use is how a natural-language request reaches the system that fulfills it, such as an internal API, a database or a filesystem."

Then he turned to the custom shell tool and suggested replacing it with `bash`, one of the Anthropic-schema client tools. "Anthropic publishes schemas for standard dev operations: bash, file editing, desktop control and browser control. They are trained-in, so Claude calls them reliably."

"Does Anthropic run the commands, then?"

"No. They are client tools. Your application still executes each command and sends back a `tool_result` block."